Some missing activities go undetected even when you compare stored activities with current results every day. The Compliance API's Security posture endpoint may show no trace of an attestation on an automatic control, or may show only `status` `failed`, which resembles what the automatic check reports. Where the response omits the attestation in this way, an activity missing from your store is beyond what the daily Security posture check can find.